The branded presentation skill for Archie, OffDeal's agent on the Claude Agent SDK, was built by a banker rather than an engineer. The banker taught Claude the investment bank's design system: fonts, margins, indentation and 20 different slide templates. "End-to-end, no engineering was required, and now every banker on the team can use it," said CEO Ori Eldarov. "We've created hundreds of decks since then." According to Anthropic's case study, a deck takes about an hour with Archie, against 30 to 40 hours for a traditional team's research, production and review cycles.